Looking at the state file for a Claude-powered knitting-pattern checker, a developer reads `"round": 0` under `best` and assumes it is a bug. He also wonders how many fields he is obliged to fill in himself.

In eval hill-climbing (iterating on a Claude app against a fixed eval), `_state.json` holds loop state and report config. Its `best.round` value is 0-indexed, and 0 means the baseline, so his file says the starting point is still the best run.

Everything in the file is optional except the split ids, which list the cases read while iterating and the cases held for scoring:

```json
{ "train_ids": ["case_01", "case_02"],
  "test_ids": ["case_03", "case_04"] }
```

He adds `metrics` or `perf_fields` when he wants to override what the report infers from the data, for example to label `cost_usd` as "Cost" with the unit `$`.